Every request from a video editing assistant carries the definitions of all its effects, transitions, audio filters and export tools. A user who asks to trim a clip needs perhaps two of them. The developer has started writing keyword rules that guess which definitions to send, and the rules miss unusual phrasings.

The Claude API offers a server-side tool for this: the tool search tool. It lets Claude dynamically discover tools from a large library without all the definitions being loaded into the context window. Claude finds what it needs on its own, so the guessing rules can go.

Tool search is meant for exactly this shape of problem, where there are many tools but only a few are relevant to any given request. It also works well with prompt caching, because the schemas that Claude discovers are appended to the request instead of swapped in.